**Whole company or one team?**

*We get a limited number of smart reports each month on Claude Enterprise, so I figured one giant company-wide report is the best value. Good plan?*

A narrower scope serves you better. Smart reports are more useful when aimed at a functional team, such as sales, finance, marketing, or engineering, than at the whole organization. At team level, the clusters Claude forms from the sessions are specific enough to act on. The analysis also stays on spend and adoption: which kinds of tasks people do, which surfaces and connectors they use, and what it costs. Each organization can run up to 10 reports per month at no charge, which leaves room to cover several teams separately.